Re-running failures at higher effort, on the Claude API, means running all tasks at a low `output_config.effort` level and repeating only the failed ones at a higher level. Adopt it for the cost saving, not for a quality lift. Its accounting has two items beyond the requests themselves: the cost of the checker that detects failures, and the doubled wall-clock time on each failed task. The technique requires a Claude model that exposes an effort parameter and a workload with a usable failure signal.